`Anthropic.Message` is the type of the result of `client.messages.create()` in the Anthropic TypeScript SDK, and its counterpart for the request is `Anthropic.MessageCreateParams`, which covers parameters such as `model`, `max_tokens` and `messages`. The library includes definitions for all request parameters and response fields of the Claude API. Their docstrings appear on hover in most modern editors.

```typescript
const client = new Anthropic();

const params: Anthropic.MessageCreateParams = {
  max_tokens: 1024,
  messages: [{ role: "user", content: "Hello, Claude" }],
  model: "claude-opus-5-6"
};
const message: Anthropic.Message = await client.messages.create(params);
```